**Requests that share only a static opening**

Suppose many Claude API requests start with the same system prompt and then each carries a different user message. The cacheable part ends where that system prompt ends, so the marker for how much to cache has to sit there. A top-level `cache_control` field, which turns on automatic prompt caching, puts the marker on the final block of the request, so by itself it won't do for this pattern. What fits is an explicit cache breakpoint closing the static content, written in Python as:

```python
system = [{"type": "text", "text": shared_text, "cache_control": {"type": "ephemeral"}}]
```